# Timeline: Claude Code 2.1.277 and 2.1.278 on Bedrock, Vertex and Foundry

Claude Code, Anthropic's agentic coding tool, can run through third-party providers as well as the Claude API. Two consecutive changelog entries altered what users of those providers see.

**2.1.277, instructions given to Claude.** On Bedrock, Vertex and Foundry, the Bash sandbox instructions moved to the first-party wording, which frames the sandbox as the boundary of what the task was given. Workflow scripts changed on the same three providers. A prompt that a script computes for `agent()` now reaches the subagent framed as script-authored text, so the safety classifier does not read it as the user.

**2.1.277, VS Code.** The Account & usage dialog and the session manager gained the session's cost and token usage where plan limits do not apply, namely Vertex, Bedrock, Foundry and API key use. Other VS Code additions were a Sign out row with `/logout`, a Copy response button with `/copy`, an "Unarchive all" action on Archived sessions, and running tasks such as background shells in the agent map, each with a Stop and reachable through `/tasks`.

**2.1.278, auto mode.** The classifier that auto mode uses now defaults to the server-side one for Claude API and Enterprise users, and on Bedrock, Vertex, Foundry and gateways. The server-side classifier does not charge for classifier overhead, and Claude Code warns on a billed fallback. On Bedrock, Vertex, Foundry and gateways, this setting opts out:

```bash
CLAUDE_CODE_AUTO_MODE_SERVER=0
```

**2.1.278, `/status`.** A new row named `Auto mode server` shows whether the current session's auto mode classifier runs on the server.